CREparser Deal Review, a Claude marketplace connector for commercial real estate documents, pairs a show tool with a validate tool for five document types: offering memoranda (OMs), rent rolls, T12 operating statements, estoppel certificates and CAM (common area maintenance) reconciliations. Its listing also names a `billing_validate` tool.

```
om_show          om_validate
rentroll_show    rentroll_validate
t12_show         t12_validate
estoppel_show    estoppel_validate
cam_show         cam_validate
billing_validate
```